Claude Fable 5 performs reliably on straightforward tasks, but those tasks alone are a poor measure of it. Testing confined to simpler workloads tends to undersell the model's capability range. The teams with the best outcomes point Claude Fable 5 at their hardest unsolved problems. That includes work that prior models could not manage because it was too ambiguous, too long-running, or too complex.